**Q: How does the regulatory-legal plugin in claude-for-legal get US federal rulemaking data, and what fields come back?**

Its `reg-feed-watcher` skill uses the Federal Register API as one of its free, always-active feeds:

```
https://www.federalregister.gov/api/v1/documents
```

According to the skill, this API covers all US federal agencies. For each regulator on your watchlist, Claude is told to query it by agency slug (the identifier the API uses for an agency), by date range since the last check, and by document type. The skill says the response is structured data containing the document type, title, abstract, effective date, citation and, for NPRMs (proposed rules), the comment deadline.